ECDSA keys on the certificate authority (CA) of an MCP tunnel in Claude Enterprise are limited to three named curves: P-256, P-384, and P-521. An ECDSA CA on any other curve doesn't meet the requirements for bringing your own certificates. Among the three, Anthropic recommends ECDSA P-384 when you create a new CA.